Staging, sandbox, and two production environments are kept apart in the Claude Console organization of a warehouse voice-picking assistant. Test traffic inflates the weekly numbers, so the developer wants a report covering only the two production areas.

With each environment in its own workspace, the `workspace_ids[]` filter on the legacy Usage and Cost API's usage endpoint narrows the report. Workspace IDs come from the List Workspaces endpoint and can also be found in the Claude Console. Each ID goes in as its own parameter:

```bash
curl "https://api.anthropic.com/v1/organizations/usage_report/messages?\
starting_at=2025-01-01T00:00:00Z&\
ending_at=2025-01-08T00:00:00Z&\
workspace_ids[]=wrkspc_01JwQvzr7rXLA5AGx3HKfFUJ&\
workspace_ids[]=wrkspc_01XYZ789ABC123DEF456MNO&\
bucket_width=1d" \
  -H "anthropic-version: 2026-10-21" \
  -H "x-api-key: $ANTHROPIC_ADMIN_KEY"
```

Workspace keys can't authenticate this call, which needs Admin API credentials. For a new integration, the beta Usage and Cost Analytics API is the one to use.